`claude mcp add [options] <name> -- <command> [args...]` registers a local stdio MCP (Model Context Protocol) server with Claude Code. A stdio server runs as a process on your machine. Options and the server name come before the double dash, and the launch command with its arguments comes after it. The example below adds the Airtable server under the name `airtable` and puts an API key in its environment:

```bash
claude mcp add --env AIRTABLE_API_KEY=YOUR_KEY --transport stdio airtable \
  -- npx -y airtable-mcp-server
```